**Q: Our admin connected an app to our Claude Console organization last month so Anthropic bills us for it, and she's about to leave the company. Will the connection break? Does each teammate need to approve their own?**

The connection survives her departure. In linked billing (currently in beta), the link belongs to the Claude Console organization rather than to the person who approved it, so it stays active when the approver leaves.

Teammates don't need separate approvals, because a single approval covers the whole organization. An organization can have one link per app, so the existing link is the one your organization uses for that app.